If an agent in Claude Managed Agents (beta) tries to call a tool that its session does not have enabled, the server refuses the call, and no permission policy takes part in the decision. The resulting event is recognizable by its fields: the outcome appears as `evaluated_permission: "deny"`, while the field that would normally identify the deciding policy, `evaluation`, is missing.